"Find where the request failed" is the next step whenever a test of a Claude Enterprise MCP tunnel on Docker Compose doesn't pass. Two results in the log of `mcp-proxy`, the stack's proxy, send you there. Either no `request completed` line exists for the member's tool call, or the call's line has a `status` that is neither `200` nor `202`. A `401` recorded before the member signed in is normal and is not a reason to investigate.